An object in a Claude Slides deck that stays put when you press the arrow keys is part of the slide's layout, and the layout decides where it sits. The way to relocate it is to ask Claude. Only free-standing objects respond to the keyboard positioning shortcuts, which are the same on Mac and Windows: arrow keys to move the selection, Shift plus an arrow key for smaller steps, ] for bring to front, and [ for send to back.